The owner of a neighborhood bakery tracks her ad results in a spreadsheet and has no analytics tool hooked up to Claude. She wonders whether she can still get a report.

She can. The `performance-report` skill in Anthropic's Marketing plugin (knowledge-work-plugins repository) covers three cases. If a marketing analytics tool is connected, it tells Claude to discover which accounts and platforms are available and then pull performance data automatically. If a product analytics tool is connected, Claude is told to pull the data automatically. If nothing is connected, Claude is to ask the user for metrics with this prompt: "Please paste or share your performance data. I can work with spreadsheets, CSV data, dashboard screenshots described in text, or just the key numbers." The bakery owner falls under the third case and can paste her spreadsheet.